**Calling Claude from a Microsoft-based stack**

A contractor is writing a TypeScript tool that sorts maintenance requests for a university housing office. The office provides its model access through Microsoft Foundry, and she wants to know which npm package to add before writing any request code.

Microsoft Foundry is one of the platforms that the Anthropic TypeScript SDK supports. Its integration comes as a dedicated package:

```bash
npm install @anthropic-ai/foundry-sdk
```

After installing `@anthropic-ai/foundry-sdk`, she has the `AnthropicFoundry` client, the TypeScript client for reaching Claude on Foundry.

The name differs from what she may have seen in general Claude API examples, which install `@anthropic-ai/sdk` and create a client with `new Anthropic()`. The cloud platform integrations have packages and client classes of their own, and for the housing office's Foundry access the class is `AnthropicFoundry`.